For the status page of an internal code-migration tool, a developer drafts the sentence "every agent session is reviewed and verified safe." The agents run on a self-hosted Claude Managed Agents server with risk detection, Claude's daily review of sessions, turned on.

That sentence overstates the coverage in two ways. First, a check sends new or changed sessions to Claude, but it skips very large sessions, and a huge migration run might be one of them. Second, the reviewing model, Claude Haiku 5.5, can miss risky behavior, and it can also flag a session by mistake.

More accurate wording says that new or changed sessions are reviewed daily, that very large ones are skipped, and that findings can be wrong in either direction. Permission policies, credential vaults, and the egress gateway can be used alongside it.